**Claude Haiku 5.5 specs? Guessing the cheap model has a small window.**

The window is not small: Claude Haiku 5.5 has 1M tokens of context and a 128K-token max output on the synchronous Messages API, the same figures as Claude Opus 5.6 and Claude Sonnet 5.6. Pricing starts from $0.10 per million input tokens and $0.50 per million output tokens. Note the word "from", which makes those starting rates, so check the full price list when budgeting. Claude Haiku 5.5 supports adaptive thinking, meaning the model decides how much to think, and its `effort` parameter defaults to `medium` on the Claude API. Its reliable knowledge cutoff is June 2026.